A quality lead signing off estimating models asks how she can trust that a model contains only what the last step built, and not leftovers from some earlier request.

The Claude for Manufacturing plugin's CAD adapter reference requires a document integrity check around every design or CAM step, because the Fusion add-in can replay an earlier script and land its geometry during a write. Before the step, a read-only call lists every body and sketch; a fresh document should list none. After it, they are listed again, and every new one must be one the step created, by name. Anything else is foreign geometry and the step fails. Both lists go into the geometry estimate's `document_integrity`, and clean and "Not checked" results are recorded too. Foreign geometry in a fresh document means replay: the user is told to restart Fusion, with no retry until they have.